**Does `launch-your-agent` regenerate the whole overview HTML, styles included, whenever something changes?**

No. The `launch-your-agent` Claude Code skill, which helps founders build on Claude Managed Agents, writes the overview HTML a single time. From then on it edits that file in place, updating any slot whose corresponding build-sheet field has changed. The styling isn't in the HTML at all. It sits in a sibling file, `overview.css`, which the page links to and never inlines, and the skill copies that stylesheet once into `my-agent/`, the folder generated for the founder's agent. These rules come from the CLAUDE.md project file in the anthropics/launch-your-agent repository.